**Logging tool calls without deciding anything (Python Agent SDK)**

Suppose you want to see which tools an agent built with the Python Agent SDK uses, but you have no wish to allow or deny anything. Write an async function that reads the tool's name from the event dictionary, prints it, and hands back `{}`.

```python
async def log_tool_use(
    input_data: dict[str, Any], tool_use_id: str | None, context: HookContext
) -> dict[str, Any]:
    print(f"Tool used: {input_data.get('tool_name')}")
    return {}
```

The tool's arguments would be under `input_data["tool_input"]`. A function with these three parameters and a dict result is a hook callback; `HookContext` is imported from `claude_agent_sdk`, and `Any` from `typing`.